Gabriel staffs an internal help desk, and a ticket arrives from an engineer whose Claude Code model switch ended with `API error: <status> ... · model not changed`. He wants a reliable answer to send back.

The message means the API refused the minimal request Claude Code sends to verify a picked model, and the session stayed on its current model. The fix starts with reading the server's explanation, which follows the HTTP status, and acting on it. When the cause is a rate limit or a 5xx status, the engineer should wait and then pick the model again.

Gabriel also confirms the exact text before replying, because some refusals carry their own wording and have their own entries. "Model not found" and "Model is restricted by your organization's settings" are two such cases, distinct from the general `model not changed` message.